# A conversation about getting style right in an Agent Skill

*Two developers are looking at `SKILL.md`, the instruction file that Claude loads for an Agent Skill.*

**Noor:** I spent a paragraph describing how commit messages should read. Is there a better way to put it?

**Tomás:** Show it. The examples pattern gives Claude input/output pairs, the same as in ordinary prompting. It suits Skills whose output quality depends on seeing examples, because style and level of detail come across more clearly than through description alone.

**Noor:** What does a pair look like?

**Tomás:** Like this:

````markdown
**Example 2:**
Input: Fixed bug where dates displayed incorrectly in reports
Output:
```
fix(reports): correct date formatting in timezone conversion

Use UTC timestamps consistently across report generation
```
````

Include several. Another maps "Added user authentication with JWT tokens" to `feat(auth): implement JWT-based authentication` with a body line under it. Finish with the rule: "Follow this style: type(scope): brief description, then detailed explanation."

**Noor:** My other Skill produces a data format that must not vary.

**Tomás:** That is a strict requirement, as an API response would be, so give it a template. Open firmly with "ALWAYS use this exact template structure" and write out what each section has to contain.

**Noor:** Anything else you noticed?

**Tomás:** You call the same thing an "API endpoint", a "URL" and a "path". Choose "API endpoint" and hold to it. Likewise use "field" instead of alternating with "box", "element" or "control", and "extract" instead of "pull", "get" or "retrieve". One term per concept helps Claude parse the instructions and follow them.